# Troubleshooting guide: when an Anthropic MCP tunnel does not work

An MCP tunnel gives Anthropic a route to MCP servers inside a private network. The Anthropic Terraform provider (`anthropics/anthropic`, in public beta) reads one through the `anthropic_beta_tunnel` data source. The questions below follow the conditions that a tunnel imposes.

**Has Anthropic enabled tunnels for your organization?** Only organizations that Anthropic has enabled can use tunnels.

**What kind of credential is in use?** The API turns away API keys and `ant auth login` logins. Switch to a workload identity federation token.

**Does the token carry a suitable scope?** Either of two scopes is accepted: `workspace:manage_tunnels` or `org:admin`.

**Which workspace does the token belong to?** A tunnel belongs to the workspace of the workload identity federation token, so check that the token's workspace is the one you expect.

**Does the tunnel have a certificate?** Until it has one, the tunnel refuses MCP traffic. In the provider, the certificate is `anthropic_beta_tunnel_certificate`.

**Is the MCP server URL under the tunnel's domain?** Routing through the tunnel applies to URLs whose host is a subdomain of the tunnel's `domain` attribute. Compare the host in the server URL with that value.